**Four misconceptions about agents in Claude Managed Agents (Go SDK)**

In Managed Agents, an agent is a saved definition and a session is one run based on it. Go developers reach both through the client's `Beta` namespace. Each belief below gets their relationship wrong.

**"Starting a session is enough; the agent comes with it."** A session requires an agent that exists beforehand. The first step in Go is therefore `client.Beta.Agents.New()`, and the session refers to the result by setting this field:

```go
Agent: anthropic.BetaSessionNewParamsAgentUnion{
    OfString: anthropic.String(agent.ID),
},
```

**"If every session needs an agent, I create one per incoming request."** Agents are persistent. One creation call yields an ID, the application saves it, and all later session-creation calls pass that same ID. Agent creation does not belong in the request path.

**"The session is where the model and prompt are chosen."** `Model`, `System` (the system prompt) and `Tools` are properties of the agent object. A session may depart from them by sending the `agent_with_overrides` form of `agent`, and the change covers that one session and no other.

**"Creating agents from Go code is the standard route."** In-code creation of agents and environments is meant for cases where provisioning has to be programmatic. Otherwise the `ant apply` command of the CLI syncs them from files. A production system that does create them from Go runs the create call during setup, never while handling a user's request.